Global and regional endpoints are both available to code that uses Claude through the legacy Amazon Bedrock integration, but that code has to work without certain features, because the integration does not support all of them. This is the `bedrock-runtime` path. In the Claude SDKs, the class to use for it is `AnthropicBedrock` rather than `AnthropicBedrockMantle`.